**Is there one circuit breaker per Inference hooks frame type, or one overall? And can failed connection tests trip it?**

One overall. Inference hooks (Claude Enterprise only) send your AI security server three kinds of frames to judge: prompt, tool call and file. All three share a single circuit breaker, the mechanism that stops enforcement after sustained webhook failures such as timeouts or non-200 responses. Failures on any frame kind count toward it, so a run of failed file frames can stop every check, including those on prompts and tool calls.

Connection tests are the exception. The test prompt that **Test connection** sends doesn't count toward the breaker, so a failed test won't contribute to a trip.